**Does the Agent SDK need separate configuration for Claude Platform on AWS?**

*My Claude Code CLI already works with Claude Platform on AWS. Now I'm building an agent with the Agent SDK, and I figured it has its own AWS provider setup I'd have to learn.*

What you did for the CLI carries over, because the Agent SDK reads the same environment variables as the Claude Code CLI. Any program that spawns the Claude Code subprocess can reach Claude Platform on AWS if three things are exported ahead of the call:

- `CLAUDE_CODE_USE_ANTHROPIC_AWS`, which selects the provider
- `ANTHROPIC_AWS_WORKSPACE_ID`, the workspace in your AWS-linked Anthropic organization
- one form of authentication: either `ANTHROPIC_AWS_API_KEY` (a workspace API key) or AWS credentials

If both forms are present, the API key takes precedence.